**`/chrome` versus `@browser` in the VS Code extension**

*Question:* I've seen both `/chrome` and `@browser` mentioned for the Claude Code VS Code extension, and I've been treating them as the same thing. Do I type `/chrome` when I want Claude to go test my site?

*Answer:* They do different jobs. Typing `/chrome` in the prompt box lets you check or manage the connection to Chrome. To give Claude an actual browser task, such as testing your site, type `@browser` followed by the task:

```text
@browser go to localhost:3000 and check the console for errors
```

Replace the address with your app's. Use `/chrome` when you want to see the state of the connection, and `@browser` when you have work for Claude to do. Browser tasks depend on the Claude in Chrome prerequisites, so check those first.